Two teams share one setup script at Hana's consulting firm. One reaches Claude through Amazon Bedrock, and the other sends Claude Code requests through an internal LLM gateway. She wants readable model labels for both teams and needs to know which settings apply where.

Claude Code offers three companion environment variables for each pinned model, formed with suffixes on a variable such as `ANTHROPIC_DEFAULT_OPUS_MODEL`. `_NAME` and `_DESCRIPTION` set what the `/model` picker row displays, and `_SUPPORTED_CAPABILITIES` declares which features the model supports.

All three take effect on third-party providers such as Amazon Bedrock, Google Cloud's Agent Platform, and Microsoft Foundry. The `_NAME` and `_DESCRIPTION` variables also take effect when `ANTHROPIC_BASE_URL`, which changes where requests are sent, points to an LLM gateway. Hana can put the two label variables in the shared script, and set `_SUPPORTED_CAPABILITIES` for the Bedrock team.